The crm-autopilot skill in Anthropic's small-business plugin calls the transcript of a recorded sales call its highest-value input. It has Claude extract seven fields from the transcript: the next step (what was agreed and by when, usually said in the last two minutes), whether the owner or the customer owns that step, the budget signal (any number mentioned, even in passing), the timeline, the objection, other people named, and any competitor mentioned.